A curriculum director, Ms. Bellamy, keeps a register of every outside resource her district uses, with one column for the rights holder and another for the license. A teacher leader plans to run a staff workshop using materials from the Claude Academy course AI Fluency for pK-12 Train the Trainer, and both columns are empty.

The course gives her both entries. The copyright notice is 2026 and names two holders, Anthropic and the American Federation of Teachers. The course is released under the CC BY-NC-SA 4.0 license. Ms. Bellamy records "Copyright 2026 Anthropic and the American Federation of Teachers" in the first column and "CC BY-NC-SA 4.0" in the second. That license is the one to consult for the terms that apply to the course.